**I'm new to all this, and a coworker keeps mentioning Ketryx MCP. My impression is that it lets an AI tool answer compliance questions from our own data. Have I got that right?**

That matches how the Ketryx listing in the Claude marketplace describes it. According to the listing, Ketryx MCP gives your AI tools direct access to your unified compliance data. You ask a compliance question and, in the listing's words, "get instant, auditable answers across your entire toolchain." The toolchain it names covers Jira, JAMA, GitHub, TestRail, Polarion and Azure DevOps. The terms "instant" and "auditable" are the listing's own claims about the product. Ketryx appears on claude.com under the description "Search and explore regulated software lifecycle data."